**A minimal token reply with a costly omission**

A podcast network wrote its own small OAuth token endpoint for the model gateway behind its show-notes agent. The agent runs on a self-hosted Claude Managed Agents server that uses the `oauth_exchange` credential supplier, which trades a signed assertion at that endpoint for an access token. Everything works, but the endpoint's log shows a new request before each model call, even within one session.

The endpoint returns tokens with no stated lifetime. When the reply has no `expires_in` and the token has no `exp` claim, the server still sends the token to the gateway but doesn't store it. It then has to ask for another token on every model call.

This behavior applies only when both values are missing. The fix belongs in the token endpoint: include `expires_in` in its reply, or issue tokens that carry an `exp` claim.